**Preparing Office files before a Claude request**

Imagine a folder with a budget spreadsheet, a text-only memo and a brochure full of photos, all saved from Excel or Word. None of them can be referenced as is in a Claude Messages API `document` block, which supports neither .xlsx nor .docx. The spreadsheet and the memo are converted to plain text, and that text is written into the message itself. The brochure is better exported as a PDF, since its photos can then be parsed and the PDF can be cited. The feature that supplies this built-in image parsing is PDF support.